**When an SSH host doesn't hold the session to Amazon Bedrock**

A host that doesn't hold the session to Amazon Bedrock stops `/resume` from listing saved sessions in a Claude Desktop SSH remote session. The first thing for an administrator to look for is managed settings on the host that have neither an `allowedProviders` list nor `"parentSettingsBehavior": "merge"`. If that isn't the explanation, the log is the next place to look. What the user sees in this situation is `Can't list this host's sessions.`